Suppose an eval asks a Claude model a yes-or-no question on each case, and the grader records "no" both when the model answers no and when no answer arrives at all. Two different outcomes now share one label, and the resulting score is likely to actively mislead whoever reads it. Eval audits describe this as "no answer" conflated with "negative". It belongs with the high-severity flaws that an auditor leads with when reporting to the person who built the eval.